Claude Opus 5.6 (`claude-opus-5-6`) is the default choice of advisor in Claude Managed Agents (beta), where the advisor is the model a session's primary thread consults mid-turn. It is a redacted advisor. The agent reads the advice on the server side, but the client application sees only `[{"type": "redacted"}]` in place of the advice text.